A student check and its teacher guide have to show the same item wording and the same sequence of answer choices. Any figure appearing in either one needs four pieces of markup: `<title>`, `<desc>`, `role="img"`, and `aria-labelledby`. Both conditions come from one line of the cross-cutting checklist Claude follows in k12-check-for-understanding, the skill in Anthropic's k12-teacher-skills repository that builds 1–3 item formative math checks.